An onboarding script for a fitness coaching app sleeps for a day after flagging a gym chain, then assumes success because nobody saw an error in the browser.

Neither the delay nor the assumption fits Enterprise Frontier Safeguards (EFS) on Claude Platform. Anthropic usually decides within seconds, and it can still decline a customer that the platform marked as eligible. The Claude Console displays **Pending** or **Rejected** but shows nothing for an approval.

To confirm one, the script retrieves the customer's user profile with `GET /v1/user_profiles/{id}` and reads `programs.efs` (`Programs.Efs` in C# and Go). In the Python SDK, with `profile_id` holding the stored user profile ID:

```python
client = anthropic.Anthropic()

profile = client.user_profiles.retrieve(profile_id)

print(profile.programs)
```